**Keeping MCP Inspector secrets across container restarts**

If credentials vanish each time you restart the MCP Inspector in a container, check whether its secrets directory is on a mounted volume. With a volume there, and no OS keychain to reach, the Inspector selects the file store, which persists through a restart. Without one, writing a file would be pointless because the container's writable layer does not last, so the Inspector keeps secrets for that session alone. This session-only fallback is the store named `memory`.